`external_user_details.account_status` records your own decision about an end customer's account on a Claude Platform user profile, for example `suspended`. It is separate from `enforcement_status`, which summarizes Anthropic's open restrictions and bans. Anthropic sets both `enforcement_status` and `enforcement_actions`, so you can't supply them: the API returns a `400` for a create or update request that includes either one.